**Where the Claude for M365 installer comes from**

Newly hired as systems administrator at an architecture practice, Tomasz is told to set up Claude in PowerPoint and Excel through the firm's Google Cloud project. He has heard that a guided installer exists, but he cannot work out where to get it.

The tool is the `claude-for-msft-365-install` plugin, which deploys the Claude for M365 add-in for organizations on third-party platforms such as Google Cloud Vertex AI. It is published in the financial services marketplace. In his shell, Tomasz first adds that marketplace and then installs the plugin from it:

```bash
claude plugin marketplace add anthropics/financial-services
claude plugin install claude-for-msft-365-install@claude-for-financial-services
```

The setup wizard is not a shell command. He starts it from inside Claude with a slash command:

```
/claude-for-msft-365-install:setup
```

From there the wizard walks him through the connection path he chose.